Before a quarterly review, a consumer insights analyst at a coffee company has a list of questions from leadership: which products sell best, how much shoppers spend at each store, and how many people come back to buy again.

With the Subtotal: For Brands plugin connected, he can put these questions to Claude directly. The plugin supports questions about purchases, items, brands, retailers and connections. Its listing gives five examples: top products, spend by retailer, monthly trends, average order value and repeat buyers. The answers draw on verified purchase history that consumers choose to share through Subtotal from retailer accounts such as Amazon, Walmart and Target. According to the listing, each answer is scoped to his own team's data and access settings, and queries are read-only, with limits on rows, response size and run time.